**Ultracode toggle in Claude Code 2.1.284**

Ultracode became its own toggle in Claude Code's `/effort` command in version 2.1.284. It is switched with the Tab key or with a command:

```
/effort ultracode [on|off]
```

After this change Ultracode no longer forces xhigh effort, and it stays on at any effort level. The VS Code version changed in the same release: an Ultracode on/off switch under the Effort slider replaced the slider's Ultracode stop, and the model pill shows "· Ultracode" at any effort level.